An instructor running a workshop on project design needs an example of an idea that sounds exciting but commits to too much. Phase 2 of the Parameter Fixation Strategy, in the scientific-problem-selection skill of Anthropic's Bio-Research plugin, provides one as a case study. The proposed project is to engineer a T cell to produce GLP-1 (glucagon-like peptide-1) for continuous supply. The skill's analysis finds two parameters, or project-defining choices, fixed at once. One is the problem, improving the delivery characteristics of GLP-1 receptor agonists. The other is the solution, using an engineered T cell. The skill's verdict is that fixing both gives a poor technique-application match, and it goes on to reframe the project by fixing only one of the two and letting the other float.